**How can I tell which organization a Claude API call ran under? I have keys from two orgs and my logs don't say.**

Read the `anthropic-organization-id` response header. Since February 10, 2025, Anthropic has included it on all Claude API responses, and its value is the ID of the organization associated with the API key that made the request. If you record that header next to each logged call, you can separate traffic from your two organizations after the fact. Because the header comes back on every response, the same logging code works whichever endpoint you call. The ID follows the key: swap in a key that belongs to your other organization, and the header reports that organization's ID instead.